**Trying a Claude Code plugin without installing it**

A newly written plugin can be tested with no installation step. The author passes the plugin's path when starting Claude Code, which also means the directory may live in any location. The effect covers that session alone, and later sessions load the plugin only if they're started the same way. For a plugin in `./my-first-plugin`, the path is given with the `--plugin-dir` flag:

```bash
claude --plugin-dir ./my-first-plugin
```